A developer claims a Claude Max plan's monthly API credits, never purchases any others, and then starts a Claude Code session against that Console organization. The session is outside what the credits pay for, even though the full amount is unspent. The same is true of credits from Ultra and Team plans. With only those credits available, Claude Code shows:

```text
Credit balance too low · Add funds: https://platform.claude.com/spending/billing
```